**Listing and changing API keys through the Claude API**

To get a list of API keys through the Claude API's Organization endpoints, a caller sends a `GET` request to the `api_keys` collection:

```
GET /v1/organizations/api_keys
```

Changing one of those keys means adding the key's ID to the path and switching the method to `POST`:

```
POST /v1/organizations/api_keys/{api_key_id}
```

The first operation is titled List API Keys, and the second is titled Update API Key.